No warranties or conditions, express or implied, accompany the original work that a contributor submits to Anthropic's claude-code-playground project; the work comes "AS IS". Four kinds are named as examples, and the list is not exhaustive: title, non-infringement, merchantability, and fitness for a particular purpose. There are two exceptions, namely where applicable law requires a warranty or where one is agreed to in writing. The rule appears in section 6 (Support and Warranties) of the repository's Individual Contributor License Agreement v2.2.